On macOS, Quick Entry in Claude Desktop can attach the file that another app's window has open. An administrator of a third-party (3P) deployment can disable that, so no Accessibility request appears for it and a window mentioned with @ in a chat brings no file along. Having granted the Accessibility permission earlier does not get around the restriction. The control is the boolean key `quickEntryFileSharingEnabled`, supported since 3.6556.1 and labeled "Allow sharing files open in other apps". Files that users attach on their own, and Claude's other uses of that permission, fall outside it.